Hannah runs a lunchtime reading group at a consultancy. A member enjoyed a story about a salesperson who taught himself to build tools, and Hannah wants to know whether it stands alone or belongs to a set she can follow.

The piece is Anthropic's article "How one Anthropic seller rebuilt his team's workflows with Claude Code," dated June 5, 2026, and it is part of the "How Anthropic uses Claude" series. It follows Jared Sires, an account executive turned go-to-market product manager, who built tools for Anthropic's sales team with Claude Code and shipped them through Claude Cowork.

The series name is what Hannah should watch for: the article closes by telling readers to stay tuned for more stories in "How Anthropic uses Claude."